Which endpoint do the zero data retention and HIPAA terms cover when Claude's tool inputs are held to a JSON Schema with `strict: true`? The HIPAA side depends on leaving protected health information (PHI) out of JSON schema definitions, and the zero data retention side is qualified by restrictions on Covered Models. Both sets of terms for strict tool use attach to the Messages API endpoint, `/v1/messages`.